**Missed calls and repeated calls share one cause**

One client never runs a tool that the agent requested; another runs the same tool twice. In a Claude Managed Agents (beta) session with async tools, both bugs can come from choosing the wrong signal. While other work continues the session remains `running`, and a notice about the waiting call might never be sent. A notice that is sent can list a call already in progress. Reacting to each tool call's own stream event, one time per call, replaces any reliance on webhooks or `session.status_idle`.